Over a year, a pet-insurance quoting tool has gained several CI pipelines that reach Claude Platform without stored keys. Nobody remembers which token-exchange arrangements are still active, and two pipelines no longer exist.

Those arrangements are federation rules, part of workload identity federation; a rule targets a service account. The Admin API manages them at `/v1/organizations/federation_rules`. In the Python SDK (releases from August 26, 2026 on), `client.beta.organization.federation.rules` has `create`, `list` and `archive`, matched by `ant beta:organization:federation:rules create|list|archive` in the CLI. Listing the rules and archiving the two dead ones clears the backlog.

```bash
ant beta:organization:federation:rules list
```

These endpoints are OAuth-only: they take an `org:admin` bearer token from `ANTHROPIC_AUTH_TOKEN` and reject API keys. The rule with `oauth_scope: org:admin` that gives an automated workload admin access must be created by a human in the Claude Console.